# Briefing: organization identity, roles and the member limit in the Claude API

**Identifying the organization.** The Get Current Organization endpoint retrieves information about the organization associated with the authenticated API key. Its path contains `me` rather than an organization ID:

```
GET /v1/organizations/me
```

**Roles.** The Claude API has a type named `OrganizationRole` with nine possible string values:

1. `"admin"`
2. `"billing"`
3. `"claude_code_user"`
4. `"developer"`
5. `"managed"`
6. `"membership_admin"`
7. `"owner"`
8. `"primary_owner"`
9. `"user"`

Some of the names resemble each other but are separate values. `"admin"` is distinct from `"membership_admin"`, `"owner"` from `"primary_owner"`, and `"user"` from `"claude_code_user"`.

**Member limit.** The error code `org_member_limit_exceeded`, which has HTTP status 400, means that the organization has reached its member limit. Anthropic sets that limit for the organization.

The count is not restricted to current members, because pending invites count toward the limit as well. An organization whose current members number fewer than the limit can therefore still have reached it once its outstanding invites are added. An administrator who receives `org_member_limit_exceeded` should include pending invites when comparing the organization's size with the limit.